**Tracing a Claude Tag commit or pull request to its conversation**

To learn where a code change from Claude Tag originated, follow the link on the commit or pull request, which leads to the originating Slack thread. Everyone in that channel can read the thread, where Claude's messages are posted under the Claude app. This applies to work Claude does as itself; a task using a member's personal connectors is recorded under that member's name. You can recognize Claude's own changes by their author, the Claude GitHub App.